**Switching between the allowed and denied app lists**

An organization can have both an allowed apps list and a denied apps list for Claude's computer use, and it chooses which one applies. Moving from one to the other deletes neither list. The Compliance API records the saved choice as `"allowed_apps"`, `"denied_apps"` or `"unspecified"`. The new choice always appears in `current_value`. The old one, in `previous_value`, is null when nothing was saved or it was unreadable. In the activity feed, this switch has the type `claude_computer_use_app_list_mode` (`ClaudeComputerUseAppListMode`).